`max_turns` and `max_budget_usd` are the two Claude Agent SDK bounds that cap the loop and the spend of the Claude Cookbook scheduled repository reviewer. In the Python companion script, `scheduled_review.py`, both bounds sit at the top of the file, with defaults that leave headroom for a real repository. The notebook version uses different sizing: the bounds in its cells fit only the three-file sample repository, with some headroom above the `cost_usd` figures of the recorded runs.